**Procurement wants a quote for Priority Tier tokens per minute on the Claude API. Where's the purchase option?**

There isn't one anymore. Priority Tier capacity commitments, which covered input and output tokens per minute for a specific model version, are no longer available for purchase, and service tiers are a legacy feature of the Claude API. Organizations that already have a commitment keep using Priority Tier through their contract end date, but nobody can buy a new one. If what procurement actually needs is guaranteed capacity, the route is a conversation with Anthropic's sales team at https://claude.com/contact-sales. Without a commitment, requests run on the Standard tier, which has best-effort availability.